**Resolving a `memory_path_conflict_error`**

`memory_path_conflict_error` is the HTTP 409 error from the beta Memories API for Claude Managed Agents memory stores for a create or rename whose path is taken or overlaps another memory's path. Its `conflicting_memory_id` field references the memory in the way. To free the path, the caller renames or deletes that memory and then retries. If the aim is to change that memory instead of creating a new one, the caller updates it.